Sending raw HTTP requests to the Claude API means giving up the retry handling that the SDKs supply, so the application has to reproduce it. It needs backoff, a cap on the number of retries, and respect for what a failed response says. Two decisions can come from the response itself, exactly as they do for the SDK. The go-or-stop decision is in the `x-should-retry` header (`true` or `false`), and the length of the pause is in the `retry-after` header.